Protected health information (PHI) should never go into Claude connectors, plugins, or skills in an organization that uses the HIPAA configuration. These three features fall outside the organization's BAA. An owner enabling them, for example by turning on Skills so that plugins keep working in Claude Desktop, makes them available but leaves them uncovered by the BAA, so the rule about PHI continues to apply.